A revenue operations analyst keeps his team's records tidy. A rep wants to check on a person who is not in their workspace, and he asks whether looking will quietly add a new record.

It will not. For people not in Common Room, the contact-research skill in the Common Room plugin searches Prospector, and reading Prospector adds nothing to the workspace. The search runs against `ProspectorContact` with `fullName` `like` the name and `companyDomain` `eq` the company's domain, requesting four fields: `title`, `companyName`, `seniority` and `linkedInHandle`. If several people match, the skill has Claude show them and ask which one the rep means. If no one is found, Claude says so and offers a web search on the person's name and company.